**Q: I'm new to the Claude Agent SDK, and I'd love for my agent to look things up online while it works on my code. How do I turn that on?**

Add the `WebSearch` tool to the allowed tools in your agent's options. That list names the tools that are pre-approved. In Python:

```python
options = ClaudeAgentOptions(
    allowed_tools=["Read", "Glob", "WebSearch"], permission_mode="acceptEdits"
)
```

In TypeScript, inside the argument to `query`:

```typescript
options: {
  allowedTools: ["Read", "Glob", "WebSearch"],
  permissionMode: "acceptEdits"
}
```

Here `Read`, `Glob` and `WebSearch` are pre-approved, and the `acceptEdits` permission mode auto-approves file edits. Keep in mind that this list pre-approves tools without restricting the agent to them. The agent can still call other tools, subject to the permission mode.